**Caching is enabled, yet nothing is written or read**

*Hi all! I built a tiny demo on Claude Opus 5.6 with the Python SDK: a few one-line turns, one mid-conversation system message, and `cache_control={"type": "ephemeral"}`. No cache activity shows up. Is the system message interfering?*

The likely cause is the size of the demo, not the system message. Setting `cache_control` on a Messages API request turns prompt caching on, but the conversation must also meet the minimum cacheable prompt length. Below that length, `cache_creation_input_tokens` and `cache_read_input_tokens` both report 0, and they remain at 0 until the conversation grows long enough.

Keep adding turns or test with a longer history. Once earlier turns are cached, appending a `role: "system"` entry leaves them unchanged, so the request carrying it still reads them from cache.